Lena, a technical writer, wants to build her first Claude Code plugin and has been creating folders and a manifest file by hand, unsure whether the layout is right.

`claude plugin init <name> [options]`, run from her shell, scaffolds the plugin for her. `new` is an alias for `init`.

```bash
claude plugin init my-helper
```

The plugin is created at `~/.claude/skills/<name>/`, here `~/.claude/skills/my-helper/`. The name she supplies becomes both the directory name and the `name` in the plugin's manifest. In her next Claude Code session it loads as `<name>@skills-dir`, so `my-helper@skills-dir`, unless her administrator has blocked skills-directory plugins.

The location is fixed for this command: `init` has no flag for choosing another place, so she can't point it at a project folder.